**Where the Snowflake token is added to Claude Tag's requests**

When Claude Tag calls Snowflake's HTTP API through the Snowflake connector, the credential is applied outside the sandbox, at the network boundary. That credential is Claude's own programmatic access token for Snowflake rather than any person's login. The part of Claude Tag responsible for injecting it at that point is called the Agent Proxy.